`cowork_metrics` and `chat_cowork_unified_metrics.sessions` both contain `connectors_used_count` in Claude Enterprise Analytics API user activity. The field counts successful connector calls from Cowork sessions that run in the cloud, meaning in Anthropic-managed environments instead of on the user's machine, but for dates before November 9, 2026 it leaves out most of those calls. The earlier dates are not restated. An organization with cloud sessions therefore sees the count rise on November 9, 2026 with no change in use, and it should not compare totals from before that date with totals after it.